Some users want to keep an MCP server's skills available in Claude Code while approving each load themselves. The way to get a prompt every time Claude loads one is an `ask` permission rule, which terminal users add through `/permissions`. For a server named `docs`, on Claude Code v2.1.331 or later, the entry for `ask` is:

```text
Skill(mcp__docs__*)
```

The prompt covers loads that Claude starts; typing the skill's command yourself, or sending it over Remote Control, can load it with no approval step.